**Can I actually book a Wyndham room inside Claude, or does it only help me look?**

The booking itself happens with Wyndham. The Wyndham Hotels and Resorts plugin, which appears in the Claude marketplace on claude.com under the tagline "Book thousands of hotels," covers the planning side within Claude: you can plan a trip, discover new destinations and compare hotels by talking in natural conversation. Once you have explored the options and picked a place to stay, you continue to Wyndham Hotels & Resorts and book directly there. So the research and comparison take place in Claude, and the reservation is completed with Wyndham.